**Decision guide: what to show users while Claude works**

Claude can reason before it answers, a feature called thinking, and the text of that reasoning is hidden by default. Several features give users visibility, and each fits a different need.

**You want users to read how Claude reached its answer.** In the Messages API, request thinking summaries with `thinking={"type": "adaptive", "display": "summarized"}` (Python SDK syntax). Each thinking block then contains a readable summary. The same output helps when a prompt misbehaves and you need to debug it. The price doesn't change when summaries are on.

**You want a brief indicator during thinking.** Choose thinking titles, which supply a short status line as Claude thinks. A streamed summary is possible, but on Claude Opus 5.6 and Claude Sonnet 5.6 it isn't delivered until reasoning is over, so it can't fill that wait.

**You run an agent that calls tools, and users can't tell what is happening.** Display progress updates. These are brief notes Claude writes between one tool call and the next, covering what it found and what it will do next. They work as a status line, and the reasoning itself remains hidden.

**You build on Managed Agents.** Thinking is always on there, and the agent definition offers no `thinking` field to configure. A session signals thinking through a session event named `agent.thinking`. That event contains no text, so it tells your application that thinking occurred but gives you nothing to print as reasoning. To tune the thinking, set effort on the agent's model.